The Stairwell case study, published by Anthropic, describes a new breed of cyber threat facing organizations. Attackers create custom attacks that target specific companies, instead of relying on common malware that traditional security tools easily detect. Ben Smith, VP of Engineering at the cybersecurity company Stairwell, illustrated the point with an example: "If you're a bank, it's worth an attacker's time to make special malware just for you."